During a call, a client asks a boutique adviser to lower the revenue growth assumption in a buyout workbook. She changes the cell, and half the projection stays exactly where it was.

The lbo-model skill in the model-builder plugin of Anthropic's financial-services repository lists this among its common errors in LBO (Leveraged Buyout) models: hardcoding calculated values means the model doesn't update when inputs change. The fix is always to use formulas that reference source cells. With openpyxl, the skill has Claude write a formula string instead of a computed result:

```python
cell.value = "=B5*B6"   # not cell.value = 1250
```

A related error is wrong cell references after copying, where formulas end up pointing at the wrong cells. The skill's remedy is to verify all links and use appropriate $ anchoring.